**Am I right that a review from Anthropic's metrics-review skill opens with the main takeaway instead of building up to it?**

That's right. The metrics-review skill in Anthropic's product-management plugin tells Claude to start with the "so what", meaning the most important thing in the metrics review, and to lead with it. The skill pairs this with a rule about how numbers are presented. It holds that absolute numbers without context are useless, so Claude is told always to show comparisons: against the previous period, against the target, and against a benchmark.